**I just found MCP Server Dev in the Claude plugin marketplace. What's actually inside it? One big skill, or several?**

Several. The MCP Server Dev plugin contains three skills, and they are composable: `build-mcp-server`, `build-mcp-app` and `build-mcpb`. Between them they take you through the whole process of making an MCP (Model Context Protocol) server. That process begins with picking a deployment model and a tool design pattern, continues through scaffolding the code and adding authentication, and ends with packaging the server for distribution. `build-mcp-server` is the core skill, `build-mcp-app` adds interactive UI widgets, and `build-mcpb` packages local servers into installable bundles.